# Audit worksheet: accounting for work done after a pause

Use this worksheet after pausing an agent on a self-hosted Claude Managed Agents server. Each item names work that a pause doesn't stop, even though it interrupts the agent's sessions and refuses new work.

**External tools.** Did an MCP or custom tool call complete? Calls already sent can finish although the session history shows them as interrupted. MCP tool listings can retry, and web searches and fetches can run and never appear in the history. Evidence: the tool's own records.

**Your application.** Is it stopped? It can start a custom tool call even when the agent's status is `paused`. Stop it.

**Memory stores.** Were there late writes? The worker's token can write for up to an hour, `paused` or not. Complete all the steps to stop the sandbox, and audit memory changes.

**Coordinators.** Does another agent use this one as a subagent? A coordinator's session isn't paused, its sandbox can keep its access, and the subagent's calls can start or finish even at `paused`. The list of the paused agent's sessions omits these sessions, so this Python SDK listing won't reveal them:

```python
client = Anthropic()

agent = client.beta.agents.retrieve("agent_local_011CYm1BLqPXpQRk5khsSXrs")

for session in client.beta.sessions.list(agent_id=agent.id, include_archived=True):
    print(session.id, session.environment_id, session.status)
```

Pause every coordinator whose sessions have the agent in `agent.multiagent` (`Agent.Multiagent` in C# and Go).

**Database.** Was it restored since the pause? A pause request or forced stop newer than the backup is lost in a restore, and agents can work again.